**The two message events as seen from the primary stream**

`agent.thread_message_sent` and `agent.thread_message_received` record messages between threads in a Claude Managed Agents (beta) multiagent session. On the primary stream, which is the session-level stream showing the coordinator's trace, they read as follows:

| Event | Meaning on the primary stream |
|---|---|
| `agent.thread_message_sent` | The coordinator gave an agent a task or follow-up |
| `agent.thread_message_received` | An agent's report or question reached the coordinator |

The table is valid for the primary stream alone. Direction is relative to whichever thread's stream carries the event.